Get Compliance Settings is an endpoint of the Claude API, called as `GET /v1/organizations/compliance_settings`. It retrieves your organization's Compliance Settings, the record that reflects whether the Compliance API is enabled for the organization. The answer is carried in the response's `state` field, whose `type` is either `enabled` or `disabled`.